**Do I need to download new versions of Claude Duet for Mac by hand? My Mac login isn't an admin account, if that matters.**

The app downloads updates by itself and usually installs them when you quit. To check right away, choose Claude Duet > Check for Updates.

Your account type does matter. With a non-administrator Mac account and the app in Applications, click "Install Update" when asked, enter an administrator's password, and click "Install and Relaunch" if that prompt appears.

Should you see "Can't update on this Mac," follow the message in the alert. Where your organization manages updates, ask your admin.